**`ANTHROPIC_API_KEY` and other settings that outrank Google Cloud in `ant`**

`ANTHROPIC_API_KEY` takes priority over the settings for Claude Models on Google Cloud (Anthropic managed) in the `ant` CLI (use 1.43.0 or later). So do `ANTHROPIC_AUTH_TOKEN`, `ANTHROPIC_PROFILE` and the five variables of Anthropic's Workload Identity Federation. All must be unset. The flags `--profile`, `--api-key-stdin` and `--auth-token-stdin` outrank the Google Cloud settings as well and must be left out.

```bash
unset ANTHROPIC_API_KEY ANTHROPIC_AUTH_TOKEN ANTHROPIC_PROFILE
unset ANTHROPIC_FEDERATION_RULE_ID ANTHROPIC_ORGANIZATION_ID ANTHROPIC_SERVICE_ACCOUNT_ID
unset ANTHROPIC_IDENTITY_TOKEN ANTHROPIC_IDENTITY_TOKEN_FILE
```